**Can someone sort the Claude API cost levers into risky and safe?**

*First week on this project, and every option looks equally scary to me.*

There are two groups, split by their effect on output quality.

Free wins lower what you pay and leave quality intact:
- prompt caching
- input-token hygiene, which includes a prompt audit
- loop hygiene
- output-token hygiene
- batch processing

Tradeoffs exchange cost for intelligence:
- budgets
- effort
- model choice
- multi-model architectures

Each tradeoff changes what the model can do, so pushing one too far costs quality. Work through the free wins first and take up the tradeoffs last. One caution applies to the safe list: batch processing preserves quality but adds latency.